**A product code that no dictionary lists: following one string into Claude**

Suppose a hardware distributor sends Claude this sentence to evaluate: "The customer returned the Zorvexa-9 bracket." Most of the words are ordinary English. "Zorvexa-9" is a name that the company made up last week.

To the developer, the sentence is a series of characters. Claude does not process it in that form: the characters are first encoded into a series of tokens, the smallest individual units of a language model. The developer usually sees none of this, since tokens are typically hidden when one works at the "text" level. They become relevant on examining the model's exact inputs and outputs.

The sentence shows why tokens come in different sizes. Larger tokens improve data efficiency, during pretraining (the initial training on a large unlabeled corpus of text) as well as during inference, so they are used when possible. A new name poses a different problem. Smaller tokens are what allow a model to handle uncommon words, or words that it has never met, and "Zorvexa-9" is such a word. The exact division of this string is not something to guess from its spelling.

Behind both cases stands the tokenization method, meaning the scheme by which text is divided into tokens. Its choice can have an impact on three things:

- the model's performance
- the size of its vocabulary
- its ability to handle out-of-vocabulary words

The third item is the one that the invented product name tests directly.